**We're moving a nightly analysis workload to the Messages Batches API. A colleague says the sandbox either won't work there or has its own rate. Which is it?**

Neither. The code execution tool, which lets Claude run Bash commands and work with files in a sandboxed container, can be included in Messages Batches API requests. Its tool calls are priced the same in a batch as in regular Messages API requests.

The usual rules therefore carry over. Code execution is free beyond token costs when the request includes `web_search_20260209` or `web_fetch_20260209` (or later versions). Otherwise it is billed by execution time with a 5-minute minimum, at $0.05 USD per hour per container after the organization's 1,550 free monthly hours.